A connector declared in `.mcp.json` is not proof of a working connection, and marking it as working could make users believe something is wired up when it isn't. For that reason the privacy-legal plugin separates two marks. The ✓ is reserved for integrations where an MCP (Model Context Protocol) tool call really succeeded, while ⚪ goes to configured-but-untested ones, along with a single line on how to confirm them. Claude receives this rule from the cold-start-interview skill in the claude-for-legal repository.